Orchestrating subagents (specialized agents that take on delegated work) is native to Claude's latest models, with current models including Claude 4.6 and later. They recognize when delegation would help and do it proactively, so the developer's task is to make well-defined subagent tools available and describe them in the tool definitions. The thing to monitor is overuse. Claude Opus 4.6 has a strong tendency to spawn subagents where a direct approach suffices, such as code exploration that a grep call handles faster. Claude Opus 5 delegates more readily than prior models.